Monochrome art needs no color controls, and neither does art whose colors are fixed, so in both situations the sidebar leaves color pickers out. They appear only when the viewer is meant to adjust the palette. That rule decides whether the optional Colors section is included in a p5.js artwork that Claude builds under the algorithmic-art skill in the anthropics/skills GitHub repository.